# Reference note: which Claude Team plan billing tasks an Owner does in settings, and which need Support

Billing work on the Claude Team plan splits into two groups. Some tasks are done by an organization Owner in Organization settings > Billing, while others are requests that Anthropic reviews.

## Done by an Owner in Organization settings > Billing

- **Replacing the payment method.** The Owner updates the card that pays for the Team plan on this page.
- **Changing the name on invoices.** While adding or updating the payment method, the Owner checks "Use a different name on invoices" to use a name other than the one tied to that payment method.
- **Resubscribing.** If the organization's Team plan access is no longer active, an owner can resubscribe from the same page.

## Sent to Anthropic's Support team

- **Tax exemption.** Sign-up currently offers no way to create a tax-exempt Team plan account. The organization subscribes first and then sends its tax-free verification document to Support, using the message icon in the bottom right of the Help Center. When the Billing team has reviewed it, Anthropic can mark the account as exempt manually and refund any tax charges through a credit note.
- **Billing email changes.** A new or additional invoice address is requested from Support. An Owner must authorize it, and the account Owner must be copied when recipients are added.

## How tax relates to both groups

The billing address decides which tax jurisdiction applies to the organization. Exempt status is a separate matter that depends on the document review described above.